If a Notion key should only ever be substituted into requests bound for `api.notion.com`, Claude Managed Agents (beta) lets the developer say so on the `environment_variable` vault credential. Naming specific domains is the strongly recommended choice for security, as unauthorized hosts then never receive the key. When the destinations are impossible to list in advance, `"type": "unrestricted"` is the alternative. The specific list uses `"type": "limited"` and lives in the `allowed_hosts` array of `networking`.